**Q: I'm building my first chat app on Claude. What actually happens between the user pressing Send and the reply showing up on screen?**

The message travels through five phases, and every interaction between an application and Claude through the Anthropic API follows them:

1. Request to server: your web or mobile app sends the user's text to your own server.
2. Request to the Anthropic API: your server passes that text to Anthropic.
3. Model processing: Claude works on the input and generates text.
4. Response to server: the Anthropic API sends the result back to your server.
5. Response to client: your server forwards the generated text to the app, which displays it.

A question such as "What is quantum computing?" therefore makes two hops out, gets processed, and makes two hops back.